**Why a long task uses more of a Claude plan than a short question**

Someone who asks Claude to research a topic on the web and build a spreadsheet from the findings should expect to spend more of their plan's usage than someone who asks a brief question. Web searches, code execution, and file creation in a longer task generally raise consumption. The pattern applies in the unified Claude experience, which merges chat and Claude Cowork into a single conversation for Pro, Max, and Ultra subscribers and for Team and Enterprise organizations where **Chat and Cowork unified** is on.